One tool server does everything at a community theater: seat maps, volunteer rosters, refunds. The developer exposed all of it to a Claude-based box-office helper over a private link and added no login, reasoning that the link already authenticates traffic.

Hardening an MCP tunnel on Claude Platform (research preview) involves two changes on each upstream MCP server, the tool server behind the tunnel.

The server should require OAuth, configured as the MCP authorization spec describes (modelcontextprotocol.io/specification/2025-11-25/basic/authorization). The tunnel does provide transport authentication, and OAuth adds defense in depth on top of it. OAuth also makes user-level authorization possible at the data layer, so access can depend on who is asking.

The server should also expose only the tools and data that its purpose requires. A box-office helper needs seat maps and perhaps refunds, so the volunteer rosters come out of that server. Both recommendations apply to every server behind the tunnel.